**An `opus` subagent under an unresolved Bedrock ARN**

On a provider other than the Anthropic API, a Claude Code subagent that asks for the `opus` alias can end up on the parent conversation's model. This happens if the parent model's family can't be determined, for example because the parent is identified by an Amazon Bedrock ARN that Claude Code is unable to look up. No other alias is subject to this rule. To say which Opus version should run, set `ANTHROPIC_DEFAULT_OPUS_MODEL`.